Claude Models on Google Cloud (Anthropic managed) calls for a worker that you implement yourself when you self-host Claude Managed Agents (beta). Use your own implementation in place of the `ant` CLI worker and in place of the Python, TypeScript or Go SDK workers. A custom worker calls the Environments Work endpoints directly and does what the SDK workers do, such as acknowledging work items and sending heartbeats.